**Q: My cost spreadsheet prices every Claude cache read at 10% of input. That's still right across the board, isn't it?**

Not for every model. In Claude API prompt caching, the price of cache hits and refreshes (reusing a cached prefix) varies by model, as a multiple of the base input price:

| Models | Multiplier |
| --- | --- |
| Claude Fable 5.2, Mythos 5.2, Fable 5.1, Mythos 5.1 | 0.025x |
| Claude Opus 5.6, Opus 5.5, Sonnet 5.6, Sonnet 5.5 | 0.05x |
| All other models | 0.1x |

Your 10% figure is the standard multiplier and holds for models such as Claude Opus 5 or Claude Haiku 4.5. For Claude Opus 5.6 it would double the real price, which is $0.20 per million tokens against $4 base input. Give the spreadsheet a per-model rate.